A team that keeps its test agents in one Claude Platform workspace and its live agents in another cannot see both sets through one interactive sign-in. The Claude API returns only what belongs to the workspace of the calling token, and the token from `ant auth login` is tied to a single organization and at most a single workspace. To move between the two from the Anthropic CLI (`ant`), the team signs in separately for each workspace and stores each sign-in as its own named profile.